Inkbox is a plugin in the Claude marketplace, listed at claude.com/marketplace/plugins/inkbox. The listing carries the tagline "Email, SMS, iMessage, and WhatsApp for AI agents" and offers an "Add to Claude" button. The four channels named in that tagline are the messaging services the plugin opens to an AI assistant, with WhatsApp depending on whether it is enabled for the user's Inkbox identity.